Librarian Gareth oversees a research assistant that his town library offers to teen patrons, built by a colleague on Anthropic's API. Filters are in place, yet he notices that teens sit down at it with no idea what sensible use looks like. He has been explaining it one patron at a time at the desk.

His instinct matches one of the example safety measures in Anthropic's guidelines for organizations serving minors: educational resources and guidance for minors on safe and responsible use of the product. The library can turn his desk explanations into material every teen receives, such as a short introduction written for that age group. The library prepares this guidance itself, tailored to its own assistant. It is one suggested measure among several, alongside age verification, content moderation and filtering, and monitoring and reporting mechanisms.